On her first day at an insurance firm, Adaeze finds a sign-in command for Claude Code in her old notes, with an extra flag attached. Her new employer's administrators, however, route Claude Code sign-in through their own server.

That server is the Claude apps gateway, which administrators self-host to put SSO and policy in front of Claude Code. When managed settings require a Claude apps gateway sign-in, Adaeze must drop the flags and run the plain command in a terminal, on Claude Code v2.1.316 or later:

```bash
claude auth login
```

That means leaving out `--email`, `--sso` and `--console`. If the command points her to `/login`, she doesn't type that at the shell prompt. She starts an interactive session with `claude` and runs `/login` inside it.